**`credentialHelper` for a plugin marketplace**

`credentialHelper` is a string field of an `allowedPluginMarketplaces` entry in Claude Desktop on 3P (third-party deployments). It names an executable that prints the access token to send when the marketplace is fetched. The token is sent as the Git password for the user `x-access-token`, which GitHub, GitLab and Azure DevOps accept. For `url` sources it is sent as `Authorization: Bearer`. Other forms exist for hosts that need a username or for custom HTTP headers.

```json
{
  "source": "github",
  "repo": "example-org/private-plugins",
  "credentialKind": "credentialHelper",
  "credentialHelper": "/usr/local/bin/marketplace-token"
}
```